**Expressing a 99.9 target over 30 days in Datadog**

A target of 99.9 across a `30d` timeframe, with a warning level of 99.95, is written in the Datadog API as the threshold `[{"timeframe":"30d","target":99.9,"warning":99.95}]`. Thresholds of this form belong to an SLO (service level objective), whose `type` must be `metric`, `monitor` or `time_slice`. As the datadog-api skill in Anthropic's claude-tag-plugins repository documents, later changes or removal go through PUT or DELETE on `/api/v1/slo/{id}`, and the initial creation uses `POST /api/v1/slo`.